**Session limit errors and GA admin methods in PHP**

When a session reports reaching a tool use limit or a compaction limit, the error types that Anthropic's PHP SDK defines are `tool_use_limit_reached_error` and `compaction_limit_reached_error`. They shipped on 2026-11-02, together with generally available methods covering spend limits, analytics and role-based access control (RBAC), and a `user_profile_id` on Workspaces and External Keys. The release containing all three changes was 1.4.0.